If **Edit** is unavailable on the **Direct messages** row at `claude.ai/admin-settings/claude-tag`, check the **Enable Claude Tag in Slack** switch on the same page, since the button is unavailable whenever that switch is off. With the switch on, **Edit** opens a dialog where an organization Owner turns Slack DMs with Claude on or off, and the change saves as soon as the toggle is flipped. That Claude Tag toggle is labeled **Allow direct messages**.